**Q: After deleting a chat file with the Claude Compliance API I see two ID fields in the response. I take it `claude_file_id` is the one to read?**

That's correct. A call to `DELETE /v1/compliance/apps/chats/files/{claude_file_id}`, which permanently deletes the file, returns a `FileDeleteResponse` object. In it, `claude_file_id` is the ID of the file that was deleted. The `id` field is deprecated and always has the same value, so `claude_file_id` should be used instead. The object also has an optional `type` field, a constant string confirming deletion, whose default is "claude_file_deleted". Since `type` is optional, client code should not depend on its presence.